# The Claude Code VS Code extension: what a session looked like after 2.1.354

Version 2.1.354 of Claude Code (December 21, 2026) changed both what the VS Code extension tells its user and how some sessions begin.

The first addition serves people who switch windows while Claude works. In the extension's new look, system notifications can signal that Claude needs attention. They are optional, and the setting `claudeCode.systemNotifications` turns them on.

The second addition concerns prompt caching. When `DISABLE_PROMPT_CACHING`, or a per-model variable such as `DISABLE_PROMPT_CACHING_OPUS`, turns caching off, the extension began showing a warning, which can be dismissed.

Two starting conditions also shifted, in VS Code and the terminal alike. A new session with fast mode on stayed on Claude Opus 5.5 wherever Opus 5.6 can't run fast. A user who prefers the newer model picks Opus 5.6 in the model menu.

The other shift was specific to Amazon Bedrock. There, `sonnet` and `opusplan` moved from Sonnet 4.5 to Sonnet 5.6 in most regions, and a session moved to Sonnet 5.6 started in auto mode if no permission mode had been set. Setting `disableAutoMode` to `"disable"` stops that start. The model move also turned the to-do list off, both on Bedrock and on Claude Platform on AWS, where the earlier model was Sonnet 4.6. This variable keeps the list:

```bash
export CLAUDE_CODE_ENABLE_TODO_TOOLS=1
```